"Seven security projects for defenders to start now," written by Anthropic Cybersecurity Lead Michael Moore and dated December 18, 2026, opens its list with these four projects:

1. Build observability that agents can use
2. Build an evergreen estate map
3. Design infrastructure for resilience and flexibility
4. Shorten vulnerability and patch timelines

Every project in the article comes with a first step that a security team can take now.